An independent consultant only wants help previewing earnings reports and sees no reason to install a whole bundle of finance tools.

Individual skills from the S&P Global Plugin can be installed in Claude Desktop without the full plugin. The skill files are in the `anthropics/financial-services` GitHub repository, and the plugin's README lists four steps:

1. Open **Settings**.
2. Navigate to **Capabilities → Skills**.
3. Click **Add**.
4. Upload the skill file or files from the repository.

He can install one skill or several, and they are available in his Claude Desktop sessions immediately once uploaded. The skills still require access to S&P Global data through a subscription. If he later wants individual skills in Claude Code, the README refers users to the Claude Code documentation for instructions.